An Enterprise admin may want to know what the Compliance API and the organization's data retention setting operate on once Claude's chat and Cowork are merged. The answer is the conversation itself, which stays on record. Export, sharing, and chat history rely on it in the same way. That is how record keeping works in the new unified Claude experience, which appears to admins as Chat and Cowork unified.